To have an explanation recorded for audit when rotating a tunnel's connector token, put free text in the JSON body of the request. The field for it is `reason`, a string or null with a `maxLength` of 1024, accepted by the Rotate Tunnel Token endpoint (`POST /v1/tunnels/{tunnel_id}/rotate_token`) of the Claude API's Tunnels API. Nothing forces a caller to supply one: sending `{}` also rotates the token. As a research preview, this API needs `anthropic-beta: mcp-tunnels-2026-06-22` and can change with no deprecation period.

```json
{"reason": "Replacing the connector host"}
```